An expired certificate falls short on a Claude Enterprise MCP tunnel, and so does one signed with an algorithm weaker than SHA-256. It makes no difference whether the certificate is your own certificate authority (CA) certificate or a server certificate that you issued. These shared rules are the validity and signature requirements. A CA under the **Your own CA** option additionally needs over 90 days left.